**I already chat with Claude all day and it saves me time. What would working "agentically" add?**

In a chat you direct every step, so the AI saves you time only while you are there. That is how AI Fluency for Scientists, the beta course on Claude Academy, motivates its part called "Learn to work agentically." Those lessons show you how to hand over a whole workflow and how to know whether you can trust the result. You finish with two things: a tested skill that does part of your work the way you would, and an agent that reports on your field every week.